`"enabled": False` on a named tool under `configs` switches that tool off while the rest of the Claude Managed Agents built-in toolset stays on. In the Python SDK entry below, `default_config` enables the `agent_toolset_20260401` toolset with an `auto` permission policy, and the two `configs` items disable the web access tools, `web_fetch` and `web_search`. These tools should be turned off unless the job needs the web.

```python
{
    "type": "agent_toolset_20260401",
    "default_config": {"enabled": True, "permission_policy": {"type": "auto"}},
    "configs": [
        {"name": "web_fetch", "enabled": False},
        {"name": "web_search", "enabled": False},
    ],
}
```